# Briefing: the reference files of the build-mcp-server skill

The build-mcp-server skill is the entry point of the mcp-server-dev plugin in Anthropic's claude-plugins-official repository. It helps developers design and build Model Context Protocol (MCP) servers, and it ships eight reference files for material that does not fit in its main instructions.

**Scaffolds**

| File | Contents |
|---|---|
| `references/remote-http-scaffold.md` | A minimal remote server in the TypeScript SDK and in FastMCP |
| `references/deploy-cloudflare-workers.md` | A Workers-native scaffold, described as the fastest deploy path |

**Design, authentication and maintenance**

| File | Contents |
|---|---|
| `references/tool-design.md` | Writing tool descriptions and schemas that Claude understands well |
| `references/auth.md` | OAuth, CIMD, DCR and token storage patterns |
| `references/versions.md` | A ledger of version-sensitive claims, to check when updating |

**Protocol features beyond plain tools**

| File | Contents |
|---|---|
| `references/resources-and-prompts.md` | The two non-tool primitives |
| `references/elicitation.md` | Spec-native user input in the middle of a tool call, with a capability check and fallback |
| `references/server-capabilities.md` | Instructions, sampling, roots, logging, progress and cancellation |

In the skill's terms, resources are triggered by the host app and expose docs, files or data as browsable context. Prompts are triggered by the user as slash commands. Sampling is triggered by the server mid-tool when the tool logic needs LLM inference.